# One log script, three outcomes

An operations assistant on the Claude API uses `claude-opus-5-6` with programmatic tool calling, so Claude's Python runs in a code execution container (tool version `code_execution_20260120` or later) and calls the application's `fetch_logs` tool. The script applies data filtering, which trims a large tool output before it reaches the model's context:

```python
server_id = "srv-01"
log_text = await fetch_logs({"server_id": server_id})
errors = [line for line in log_text.splitlines() if "ERROR" in line]
print(f"Found {len(errors)} errors")
for error in errors[-10:]:
    print(error)
```

**Outcome A: the logs arrive.** Suppose 37 lines contain `ERROR`. The script prints `Found 37 errors`, followed by the final ten of those lines.

**Outcome B: the tool fails and says so.** The application reports the failure in a normal `tool_result` block, with the message as `content`:

```json
{
  "type": "tool_result",
  "tool_use_id": "toolu_abc123",
  "content": "Error: log server unreachable"
}
```

Claude's code receives the error and can handle it. The script above has no such handling. Tool results reach the code as strings, and Python's `in` test is case-sensitive, so `Error:` does not match `ERROR` and the count would be 0. A version that checks `log_text` for the error message before filtering avoids that misleading total.

**Outcome C: the tool never answers.** The pending call eventually raises a `TimeoutError` inside the code, and the evidence appears in the `stderr` field of the `code_execution_result`. For a tool named `query_database`, a timed-out result reads:

```json
{
  "type": "code_execution_result",
  "stdout": "",
  "stderr": "TimeoutError: Calling tool ['query_database'] timed out (no response after 270s).",
  "return_code": 0,
  "content": []
}
```

In that example `stdout` is empty and `return_code` remains 0. Supported models, `claude-opus-5-6` among them, receive the error and typically try the call again.